The child thread limit in Claude Managed Agents (beta) allows a session at most 25 child threads at a time, where a child thread is any thread other than the primary one. An idle thread still occupies a place until you archive it. The primary thread is not counted. Advisor consultation threads and the threads of a workflow run are exempt.